# Worked Example: A Sensitivity Table Under the dcf-model Skill

Suppose Claude is following the `dcf-model` skill from Anthropic's `anthropics/financial-services` repository and has a Discounted Cash Flow (DCF) model whose base assumptions are a WACC (weighted average cost of capital) of 9.0% and a terminal growth rate of 3.0%. A sensitivity table shows how the implied share price moves as two such assumptions vary.

**Before starting.** The skill tells Claude not to build end-to-end. By this point the user should have confirmed the raw inputs, the projected revenue and growth rates, the free cash flow schedule, the WACC calculation, and finally the equity bridge from enterprise value (EV) to equity value to value per share. The skill's stated reason is that a wrong margin assumption found after the sensitivity tables exist forces a rebuild of everything downstream.

**Size.** Rows and columns come in odd numbers so that a true center cell exists. The standard is 5×5, and 7×7 is sometimes used.

**Axes.** In a 5×5 grid, the third row header is exactly 9.0% and the third column header is exactly 3.0%, matching the model's actual assumptions.

**Cells.** All 25 cells receive a formula that recalculates the full DCF for that pairing of WACC and growth. A typical model has three tables, which makes 3 × 25 = 75 formulas, written by an openpyxl or Office JS loop. A linear approximation, a placeholder, or a step left for the user to do by hand is not accepted.

**Check.** The cell where 9.0% meets 3.0% must show the same implied share price as the model itself. That match is the skill's sanity check that the table is built correctly.

**Format.** The center cell gets bold font and the medium-blue fill `#BDD7EE`, which marks it as the base case.